Daniel moderates a busy company-wide help channel in Slack. He wants only his five helpdesk staff to be able to call on Claude there, while other channels stay open to everyone.

Claude Tag has no per-channel responder allowlist. The restriction toggle governs who can invoke Claude across the workspace, in channels and DMs alike, and it can't be narrowed to a list of people for one channel.

An Owner finds the toggle at **Claude's access > Channels > Slack**, on the **Advanced** tab under **Access**. On Enterprise it is **Restrict to roles with Claude Tag access**, which admits only members whose role grants the **Claude Tag in Slack** capability. On Team it is **Restrict to your organization**, which doesn't always require sign-in in Slack Connect channels. Limiting Enterprise access to the helpdesk role would shut everyone else out across the workspace.